An Anthropic service account is a principal for software: it is named and non-human, with no email, no password, and no Claude Console login. It *has* credentials, meaning that a service account key or a federated token from Workload Identity Federation acts as the account. A workspace API key works differently because it *is* the credential. Since each workload authenticates as a named account, auditing which workloads acted as which service account becomes easier.